**Does `allow_package_managers` only cover language registries, or does it open GitHub and Docker hosts too?**

It opens both. In a Claude Managed Agents (beta) cloud environment with `limited` networking, setting `allow_package_managers` to `true` lets the sandbox reach these hosts in addition to your `allowed_hosts` list:

- **Code hosting:** `github.com`, `api.github.com`, `codeload.github.com`, `raw.githubusercontent.com`, `objects.githubusercontent.com`, `release-assets.githubusercontent.com`, `gitlab.com`, and `bitbucket.org`.
- **Containers:** `registry-1.docker.io`, `auth.docker.io`, `production.cloudflare.docker.com`, `download.docker.com`, and `ghcr.io`.

These come alongside the language and apt registries, such as `pypi.org` and `archive.ubuntu.com`. Access is granted per host, so the sandbox can also send uploads such as `git push` to the code hosts, with any credential the command supplies. Anthropic maintains the list and can change it.